**Four questions about which identities can sign in to the Claude API through WIF**

*What does a workload present when it uses WIF?*

It presents a short-lived identity token. Workload Identity Federation (WIF) authenticates workloads to the Claude API on the strength of tokens that your own identity provider issues. The concepts on Anthropic's side are service accounts, federation issuers and federation rules.

*Our automated jobs are registered in Okta as service applications. Do they qualify?*

Yes. Okta service application identities can be federated to the Claude API with WIF. A ticket-summarizing job that already has such an identity can use the Okta setup for WIF.

*We operate our own Kubernetes clusters. What would a pod use?*

A workload in a self-managed Kubernetes cluster can authenticate with a projected service account token, which is native to the cluster. WIF has a Kubernetes setup for this case.

*Is SPIFFE the only supported source of identity?*

No. SPIFFE, the CNCF standard for issuing identity to workloads, is one option. Its token is the JWT-SVID, a signed JSON Web Token whose `sub` claim is the workload's SPIFFE ID, in the form `spiffe://<trust-domain>/<path>`. Anthropic federates with any SPIFFE implementation that emits OIDC-compatible JWT-SVIDs, and it requires the `iss` and `iat` claims, which the JWT-SVID spec does not mandate. SPIRE, the open-source reference implementation, takes `iss` from its `jwt_issuer` server setting and sets `iat` automatically.

Apart from JWT-SVIDs, the identity sources that WIF supports include these two:

- service application identities from Okta
- projected service account tokens from self-managed Kubernetes clusters